The scheduled cleanup job that Priya maintains for a data team ended early one night. It is a Claude Code `-p` (non-interactive) run, and it reported the turn as `error_during_execution`.

Her `~/.claude/settings.json` explains one way this happens:

```json
{
  "permissions": {
    "defaultMode": "auto",
    "denyInsteadOfPrompting": true
  }
}
```

Auto mode has a background classifier check actions such as shell commands before they run, and `denyInsteadOfPrompting` (v2.1.319 or later) denies whatever would still fall back to a prompt. With both on, Claude Code ends the turn after 20 calls in a row that the classifier blocked or a safety check refused, and shows:

```text
20 actions were refused and no work went ahead in between, so Claude stopped.
```

A `-p` run reports that turn as `error_during_execution`. The message doesn't wait for a reply, so Priya's next step is to review which calls were refused.